A value such as `"metadata_only"` turns up when reading a telemetry destination, an OpenTelemetry export target, through the Claude API. It belongs to the `content_mode` field. Next to it are the boolean `enabled`, an `endpoint_url`, and `max_content_bytes`. All four are grouped under the top-level `traces` object returned by Retrieve a Telemetry Destination, `GET /v1/organizations/telemetry_destinations/{destination_id}`.